**Remembering decisions while people rotate**

On work that lasts for months, people rotate, and someone eventually asks "where did we land on this." Claude can answer, because it keeps track of the decisions made and the reasons behind them. It also speaks up if a fresh proposal conflicts with an earlier call. This role, called continuity through change, is among the standing responsibilities (ongoing jobs in a channel) that Claude Tag can hold.